**Q: Which SearchFit SEO commands write or translate content?**

Three slash commands in the SearchFit SEO plugin for Claude Code deal with producing content:

```
/create-topic
/create-content
/translate-content
```

The plugin's marketplace listing pairs `/create-topic` and `/create-content` as the commands for researching topics and generating SEO-optimized articles, that is, articles written with search ranking in mind. The third, `/translate-content`, handles multilingual localization. Content translation also appears among the plugin's 11 auto-activating skills, alongside content strategy and content briefs.